Git is the recommended store for Agent Skill directories in an enterprise. A Skill directory contains `SKILL.md` plus any bundled files, so it maps naturally to a Git-tracked folder. Keeping it there provides three things: a tracked history of changes, code review through pull requests, and the ability to roll back. For example, a Skill named `formatting-sales-reports` can live as its own folder, with edits reviewed as pull requests.